A coding bootcamp instructor is preparing a week on voice applications and needs a short list of places where beginners can start learning Deepgram, a provider of speech-to-text and text-to-speech capabilities. He already has links to the language SDKs and wants the rest.

The Deepgram README in the Claude Cookbooks, at `third_party/Deepgram/README.md` in `anthropics/claude-cookbooks`, recommends four more resources for getting started, which it counts among "our favorite resources":

- The API Playground, at https://playground.deepgram.com/
- Starter apps, in the `deepgram-starters` GitHub organization at https://github.com/deepgram-starters
- The documentation, at https://developers.deepgram.com/documentation/
- Blog posts, at https://deepgram.com/learn

The instructor can copy these four addresses into his syllabus next to the Python, Node, .NET and Go SDK links that the same README lists.